# The five shopping flows compared

The reference in the GitHub repository anthropics/commerce-agents assigns each shopping flow two kinds of tools: read and write tools, and presentation tools. The `/add-commerce-flow` command of the commerce-builder Claude Code plugin wires them when it adds a flow to a shopping agent.

| Flow | Read and write tools | Presentation tools |
|---|---|---|
| `search-discovery` | `search_products`, `get_product_details`, `web_search` when `enable_web_search` is set | `present_products`, `present_comparison` |
| `purchase-research` | `search_policies` (buying guides), `search_products`, `get_product_details`; `web_search` when `enable_web_search` is set | `present_guide`, `present_comparison`, `present_products` |
| `planning-goals` | `search_products` | `present_plan`, `present_guide` |
| `customer-care` | `get_orders`, `get_order_status`, `search_policies` | `present_order_status`, `present_guide` |
| `memory-personalization` | `save_memory`, `recall_memories`, over a `MemoryStore` | none |

The first two rows overlap the most. `purchase-research` has every tool of `search-discovery` and adds `search_policies`, used for buying guides, and `present_guide`. They are also the only two flows that list `web_search`, and both list it on the condition that `enable_web_search` is set. `planning-goals` needs a single read tool, and it is the one flow that uses `present_plan`. `customer-care` shares `search_policies` with `purchase-research` but pairs it with the two order tools. `memory-personalization` stands apart because it has no presentation tool and works over a `MemoryStore`.

Whichever flows it has, a shopping agent also carries a set of base tools: `load_skill`, `get_cart`, `add_to_cart`, `update_cart_item`, `remove_from_cart`, `get_preferences`, `get_fulfillment_options`, `checkout` and `present_suggestions`. One more, `present_disclosure`, joins the set when `enable_disclosures` is set.